Drone pilots surveying rooftops consult an assistant on Claude Opus 4.8 before and during flights. Once the drone is airborne they want answers short enough to glance at, and the long pre-flight conversation should stay cached.

The Claude API handles this with a mid-conversation system message, a `role: "system"` entry appended to `messages[]`. It needs a supporting model, such as Claude Opus 4.8, and a supporting platform, but no beta header. The request body looks like this:

```json
"system": [{"type": "text", "text": "<stable core>", "cache_control": {"type": "ephemeral"}}],
"messages": [
  ...history,
  {"role": "user", "content": "..."},
  {"role": "system", "content": "Terse mode enabled - keep responses under 40 words."}
]
```

The `system` array, which carries the `cache_control` breakpoint marking the end of a cached prefix, stays byte-identical from one request to the next. Prompt caching matches on exact prefix bytes, and the new instruction sits after the pilot's latest message, so nothing ahead of it changes.